**A C# client on Claude Opus 5 turns thinking off, then tries to change effort**

A C# application calls Claude Opus 5 on the Claude API with thinking set to the `disabled` type, and later adds a `system` message carrying a new effort level. The API rejects the request with a 400, and Claude Haiku 5.5 would do likewise. Dropping the `Thinking` field (its name in C# and Go; `thinking` elsewhere) or sending `thinking: {"type": "adaptive"}` allows the change, which is the beta feature called per-message effort.